After weeks of work, Fatima has a formal proposal to change the Model Context Protocol (MCP) specification. Along the way she also noticed one small, well-defined fix needed in the documentation. She is about to file both as tickets in the modelcontextprotocol/modelcontextprotocol repository.

Only one of them belongs in GitHub Issues. Issues in that repository are for reproducible bugs, scoped documentation tasks, and CI and release tasks, and they are filed through the issue forms. The documentation fix is a scoped documentation task, so Fatima fills in an issue form for it.

Her proposal takes another route. A formal proposal is a Specification Enhancement Proposal (SEP), and SEPs are not issues. She submits it as a pull request to the `seps/` directory of the repository.